The Zoom Meeting SDK for Web embeds the full Zoom meeting experience into a web application. This description comes from the Meeting SDK web reference in the Zoom plugin, a partner-built Claude plugin in the anthropics/knowledge-work-plugins repository on GitHub. According to that reference, the SDK offers two view options for presenting a meeting. One is called Component View, and the other is called Client View.